An accounting firm's setup script gives each invoice-reading service its own Claude API credentials and names them after the Git branch, such as `feature/Invoice_OCR`. Anthropic won't accept the name.

The script configures Workload Identity Federation (WIF), which lets a workload exchange a JWT from its identity provider for a short-lived Anthropic access token. Federation issuers, federation rules and service accounts all share one naming constraint. Each `name` must match this pattern and be 1 to 255 characters long:

```text
^[a-z0-9-]+$
```

Only lowercase letters, digits and hyphens are allowed, so the slash, the capital letters and the underscore each break the branch name. The script should lowercase the text and turn other characters into hyphens, producing `feature-invoice-ocr`. Anthropic enforces the constraint on update as well as on create.